The per-request `inference_geo` parameter, which chooses between `"global"` and `"us"` inference on Claude 4.6 and later models, is offered on three platforms: the first-party Claude API, Claude Platform on AWS, and Claude Models on Google Cloud (Anthropic managed). It cannot be used through the OpenAI SDK compatibility endpoint.